`AnthropicGoogleCloudClient` is a beta client in the Anthropic C# SDK for Claude Models on Google Cloud (Anthropic managed). It belongs to the `Anthropic.GoogleCloud` package. To give it a workspace ID, set `WorkspaceId` on an optional `GoogleCloudClientOptions` value, or set the `ANTHROPIC_GOOGLE_CLOUD_WORKSPACE_ID` environment variable. The Google managed offering has its own package, `Anthropic.Vertex`.

```bash
dotnet add package Anthropic.GoogleCloud
```